**Q: What does the Operations plugin in Claude Cowork cover? A colleague told me it's just for vendor contracts.**

Vendor work is only one part of it. The Operations plugin for Claude Cowork is built to optimize business operations, and it spans five areas:

- vendor management
- process documentation
- change management
- capacity planning
- compliance tracking

Your colleague probably met it through `/vendor-review`, the skill that evaluates a vendor with a cost analysis, a risk assessment and a recommendation. The same plugin also includes `/risk-assessment` for operational risks. If an admin manages plugins in your organization, the Operations plugin may not be available to you yet.